After her verification job passes for a month, a developer at a restaurant point-of-sale company drafts a summary: "All accesses were logged accurately." She also expects Claude Platform access events to arrive faster now that verification is running.

Neither conclusion follows from the Access Transparency transparency log, the beta signed record served by the Compliance API. The log proves one thing: what Anthropic committed to it has not changed since. It offers no proof that every access was recorded, nor that a recorded event describes the access accurately. It also leaves unchanged what Access Transparency covers and when events arrive, which is on the Activity Feed within 2 business days of the access. A correct summary reads: "Committed Access Transparency events have not been removed or altered in the history we verified."